**MCP connector on Amazon Bedrock**

Claude Managed Agents on Amazon Bedrock (beta) handles Model Context Protocol (MCP) connections differently from the other supported platforms in two respects. AgentCore Gateways take the place of MCP server URLs. The default permission policy also differs from the one used elsewhere, where the MCP toolset defaults to `always_ask` and requires user approval before each tool call.